**Plugin marketplace hardening and hyperlink rules in Claude Code 2.1.247**

Plugin marketplace hardening in Claude Code 2.1.247 has two parts. Names containing control or invisible characters are rejected, and marketplace-supplied text in `/plugin` and `claude plugin` output is escape-safe. Terminal hyperlinks in rendered markdown also changed in that version. A link renders as plain text when its target points at a network or automounter path, contains a control character, or leads with an invisible character.